**Checking whether a site visit came from Claude's hosted browser**

A website operator who wants to compare a visitor's IP address against the addresses of Claude's hosted browser needs the current list rather than a stored one, since those addresses can change over time. Anthropic publishes them at https://claude.com/.well-known/sail. Within that file, the hosted browser's addresses appear under the name `Claude-Agent`.